**How can I tell whether a prompt cache miss was big or trivial?**

Read `cache_missed_input_tokens` inside `cache_miss_reason`. Cache diagnostics on the Claude API attaches this integer to the four types that locate a divergence: `model_changed`, `system_changed`, `tools_changed` and `messages_changed`. It estimates how many input tokens came after the point where the two requests diverged, which gives you a feel for how much cacheable prefix you lost.

The estimate is derived from byte lengths before tokenization. That makes it suitable for judging magnitude, and unsuitable as a billing figure. Expect it to disagree with `usage.input_tokens` at times, and occasionally to be the larger of the two.